`https://claude.ai/api/mcp/auth_callback` is the redirect URL to register when you create an OAuth client yourself for a Claude custom connector. Claude also needs that client's ID, along with its secret in cases where the server issued one. These steps belong to the option labeled "Your own OAuth client," which is the right pick only when the documentation for the remote Model Context Protocol (MCP) server states that a self-registered client is required.